In a courier dispatcher's Slack animation, a parcel slides down the frame at one constant speed and stops dead. She wants it to come to rest more naturally.

The fix is easing, which gives smooth motion instead of linear motion. Anthropic's slack-gif-creator skill, in the anthropics/skills repository, provides it through the `interpolate` function in `core.easing`. There are two steps. First compute progress `t`, running from 0.0 to 1.0, from the frame index `i` and the frame count. Then pass `t` to `interpolate` with a start value, an end value and the name of an easing.

```python
from core.easing import interpolate

t = i / (num_frames - 1)
y = interpolate(start=0, end=400, t=t, easing='ease_out')
```

Seven easings are available: linear, ease_in, ease_out, ease_in_out, bounce_out, elastic_out and back_out. The skill suggests `ease_out` for a smooth stop, `bounce_out` for a bouncing landing and `back_out` for overshoot.